To read quarterly updates on Model Context Protocol (MCP) Inspector V2, look in the Inspector V2 Working Group's GitHub Discussions category. For async conversation, the group uses GitHub Discussions in `modelcontextprotocol/inspector`. The main place to reach the group, however, is on the MCP Discord, where its primary channel is named `#inspector-v2-wg`.